A unit test in a real-estate neighbourhood-report generator asserts that one API call condenses history at most once. It fails on reports that involve heavy web searching.

The assertion is wrong for requests with server tools such as web search. The generator uses threshold compaction on the Claude Messages API (beta `compact-2026-01-12`, edit type `compact_20260112`), which summarizes older context when input tokens reach a trigger. With server tools, the API checks that trigger at the start of each sampling iteration, so a single request may be compacted more than once. Whether it is depends on the trigger threshold and on how much output gets generated.

The test and the accounting code should accept any number of `compaction` entries in `usage.iterations`. Each is a billed sampling step that the top-level token fields exclude, so totals come from summing the whole array.